**Does the 30-day sandbox clock restart when I use the session?**

I remembered it as "30 days since last activity" for Claude Managed Agents sandboxes. And if we move to hosting the sandbox ourselves, who cleans up the tool data on our machines?

**Answer:** The period is counted from creation. Claude Managed Agents (beta) keeps sandbox state for 30 days after the sandbox is created. Session history follows a separate rule and stays until you delete the session.

As for self-hosting, that cleanup is yours. With a self-hosted sandbox, the copies of tool inputs and outputs on your own infrastructure are yours to retain or delete, so decide how long to keep them and remove them yourself.